**Our lint bot leaves comments on pull requests. How do I get Claude to read them during `/ship`?**

Add the bot's name with a plus sign. Both of Claude Code's pull request commands, `/ship` and `/steward`, accept `+botname`, and Claude then also reads that bot's comments:

```
/steward +my-lint-bot
```

If you also give `/ship` an effort level for its review, that goes first, as in `/ship low +my-lint-bot`. When you restart a watch (Claude's ongoing work on the pull request) with `/steward`, name the bot again. Only add bots you trust, because comments can lead Claude to run commands and push, and filtering by author isn't a security boundary.